How users want to work with Claude in their browsers was one of the things Anthropic set out to learn in August 2025. The company said it would turn those lessons into more sophisticated permission controls, the mechanisms that keep users in charge of what Claude can reach and do while browsing. The learning was to come from the pilot of Claude in Chrome, announced on August 25, 2025.